**How should I lay out vaults so that test sessions hit our sandbox account and live sessions hit production, when both sit behind one MCP server URL?**

Use one vault per account. With workload authorization grants (beta in Claude Managed Agents), create a separate `wag` credential for each account, place them in separate vaults, and set `aud_tenant` to that account's identifier on the authorization server:

```bash
ant beta:vaults:credentials create \
  --vault-id vlt_011CZkZDLs7fYzm1hXNPeRjv \
  --display-name Tickets \
  --auth '{type: wag, mcp_server_url: "https://mcp.example.com/mcp", aud_tenant: "acme-sandbox"}'
```

Repeat the command with a second vault's ID and `acme-prod`. A session uses one credential for each server URL, so when you create a session, reference only the vault for the account you want.